**Q: Two things I can't find in the Managed Agents beta: token counts for one individual call to the model, and details about a refusal. Which types hold those?**

Each has its own object in the beta Claude Managed Agents API. For the token counts, use `BetaManagedAgentsSpanModelUsage`, which gives token usage for a single model request. That scope distinguishes it from `BetaManagedAgentsSessionUsageSnapshot`, which reports a session's cumulative usage at a point in time.

For refusals, the type is `BetaManagedAgentsSessionRefusalStopDetails`, an object that provides structured information about a refusal.